One command line checks Canopy's cloud infrastructure by running the tests and then synthesizing the stack:

```bash
cd infrastructure && npm test && npx cdk synth
```

The tests are CDK snapshot tests plus fine-grained assertions. They cover an AWS CDK stack made of CloudFront, an S3 bucket, an API Gateway HTTP API, Lambda, and a single-table DynamoDB table with global secondary indexes (GSIs). Building and checking this stack is Phase 2a of `prompts/canopy/BUILD_PLAN.md`, the Canopy build plan in Anthropic's archived AWS re:Invent 2025 demo repository.